**How does Anthropic's fraud-detection skill keep track of which states' Medicaid policies it has collected?**

It uses a checklist file. The fraud-detection skill in the healthcare plugin of the anthropics/healthcare GitHub repository includes `state-policy/STATES.md`, titled "State Medicaid policy scrape — checklist", which has one row per state. The file describes a loop that works through those rows. The loop picks the first row marked `[ ]`, discovers the index URL where that state lists its Medicaid policy, and scrapes the policy-PDF links in Chrome. It then writes `<state>.json`, which the checklist calls the fetch-reference source entry, and flips the row's checkbox to `[x]`. An unchecked box therefore marks a state that the loop has yet to process.